Devon wrote a small MCP server, a program that supplies tools to Claude Code, for searching his museum's catalog. He gave the search tool friendly parameter names such as `artist name` and `année`. A request then failed with this message:

```text
API Error: 400 ... tools.N.custom.input_schema.properties: Property keys should match pattern '^[a-zA-Z0-9_.-]{1,64}$'
```

The Claude API rejected the request because a top-level property name in the tool's `input_schema` breaks its naming rule. Such names must be 1 to 64 characters long and use only ASCII letters, digits, `_`, `.` and `-`. A space is not allowed, and neither is the accented letter.

Since Devon maintains the server, he fixes the schema itself, renaming the properties to `artist_name` and `annee`. The schema as a whole must also be valid JSON Schema. `N` in the message is the tool's position in the request's tool list.